**Q: How does TwinMind say it differs from other AI tools?**

TwinMind's listing in the Claude marketplace contrasts the app with what it calls "reactive AI tools." The claim is that TwinMind, which captures and transcribes meetings, builds a persistent memory of your work conversations. The listing says the result is that "Claude always has the context of what was said, decided, and promised" and that you get this without re-explaining anything. This comparison is TwinMind's own description of its product. In the terms of that claim, you would not need to retell a past meeting to Claude before asking about it.